**Finding out whether the API altered your input**

What you send to the beta Messages API (`POST /v1/messages`) is not always exactly what the model is shown, because a block that fails a binding check can be removed first. To see which blocks were changed, and which failed a check yet stayed in place, send the `thinking-binding-controls-2026-08-01` beta header and read the report in the response. It lists one entry for every such block, ordered as the blocks appeared in your request. That report is the optional `input_transformations` array on `BetaMessage`.

```json
{"input_transformations": [
  {"type": "thinking_mismatch_allowed", "path": "messages.3.content.0", "reason": "prefix_binding_mismatch"}
]}
```